A release-management bot written in TypeScript lets Claude tag builds and post announcements through the SDK's tool runner, the helper that runs Claude's tool calls. Its author worries about a half-valid reply: could a leftover call still post to the team channel?

On models later than Claude 5.5, a response that doesn't match its schema can stop with `schema_enforcement_failed`. Strict tool calls that came before the mismatched one can stay in that response. In the Python and TypeScript SDKs, the tool runner doesn't run the calls that stay, with some exceptions that are specific to the tool runner.

If the bot also sets an output format for structured outputs, the runner can raise the same error as `client.messages.parse()`: `AnthropicError` in TypeScript, `pydantic.ValidationError` in Python. That error doesn't name the stop reason, so the bot should catch it. The SDK won't retry the request.